**Uploading works fine in my TypeScript project, but what can I actually do with a file afterwards in Claude's Files API? Is there more than upload?**

Yes. The Files API stores files so that Messages API requests can reference them by ID, and the TypeScript SDK (`@anthropic-ai/sdk`) has four management methods on `client.files`:

- `list()` enumerates your uploaded files.
- `retrieveMetadata(fileId)` reads the metadata of one file.
- `delete(fileId)` removes a file.
- `download(fileId)` fetches a file's content.

The `fileId` argument is the `id` value that the upload call returned. These calls go out with no beta header and need SDK 0.119.0 or later. The Files API isn't available on Amazon Bedrock or Google Vertex AI.